**Q: In the Antwork plugin there's a skill named just `antwork`, with no suffix. What's that one for?**

That skill is the router for the Antwork social-media toolkit, part of the Antwork plugin in the Claude marketplace. Its description says to use it when someone wants a multi-step Antwork workflow through the plugin's MCP (Model Context Protocol) connector. The examples it gives include a content calendar, repurposing one piece across platforms and a campaign. It sits alongside more specific skills such as `antwork-calendar` and `antwork-campaign`, whose names carry a suffix for their task, while `antwork` is described as the router for the toolkit.